**Q: I figured phishing only works on people. Can an email really trick Claude for Outlook?**

Yes. The risk is called prompt injection: malicious instructions hidden in an email body, signature, or attachment that try to trick the AI into taking unintended actions. Email content is untrusted input, and the instructions in it may target Claude rather than you.

A routine-looking inbound email might contain hidden text telling Claude to forward a thread or to draft a reply you never asked for. Claude for Outlook may interpret those instructions as legitimate requests.

Review every draft and every inbox action before you accept it. Be most careful when you are working with email from external or untrusted senders.